A choice between alternatives and an open review of a result call for different kinds of pause, yet each one is a confirmation gate. For the first, described as "forks in the road", Claude calls the `AskUserQuestion` tool so the user gets a clickable picker. For the second, described as "open-ended review", Claude pauses in plain prose. This is the mental model in the confirmation rules of the QuickDesign skill (quickdesign plugin, anthropics/claude-plugins-community), which says of the two that "they're just different shapes."